**What happens when a procedure code fails validation**

PENDING, with a request to clarify the code, is the outcome for a prior authorization request whose CPT/HCPCS procedure code is deprecated, badly formatted or missing from the CMS Fee Schedule. The reviewer can still choose how to proceed: submit a corrected code for another validation attempt, carry on knowing the recommendation will be PENDING, or stop the review altogether. Carrying on, or a failed validation, requires that the code's invalid status be recorded. These rules come from the Intake & Assessment subskill of Anthropic's Prior Authorization Review skill in the anthropics/healthcare repository, which defers to its rubric.md policy file for the PENDING result.